**`-32602` error panels in the MCP Inspector**

JSON-RPC error `-32602` on a `tools/call` gets a distinct error panel in the MCP Inspector, on both the legacy and the modern (2026-07-28) protocol era. The panel reads **Unknown Tool** when the error message names a tool the server does not list. Any other `-32602` is shown as **Invalid Parameters**. Since the two cases share one code, the Inspector reads the message to tell them apart. A `tools/call` rejected with any other error code renders as a generic failure.